If you have several coding tasks and don't want to take them one after another, the Claude desktop app's Code tab can carry them at the same time. You open more conversations with Claude from the sidebar, and you may give each one a Git worktree of its own, though that is optional. Claude Code Desktop refers to these simultaneous conversations as parallel sessions.